Consider an application that sends the same 980-token system prompt to Claude Sonnet 4.6 many times. That model caches prompts only from 1,024 tokens up, so every request pays the uncached input price. Since reading from the cache is much cheaper than processing uncached input, adding enough content to cross the line can reduce overall spending. The line is the minimum cacheable prompt length of Claude prompt caching, and the approach fits frequently reused prompts that are only slightly too short.